A manufacturing analytics company runs agent workers on its own servers near the factory data. An engineer generates an environment key in the Console, gives it to a worker, and finds that it doesn't authenticate. The company reaches Claude through Claude Platform on AWS, which Anthropic operates on AWS infrastructure.

Console-generated environment keys don't work against the AWS endpoint. Worker authentication is one of the three places where Managed Agents differs on this platform from the first-party API.

A self-hosted worker on Claude Platform on AWS authenticates in one of two ways: with IAM/SigV4, meaning AWS identities and signed requests, or with an AWS-Console API key. The `AnthropicSelfHostedEnvironmentAccess` managed policy is needed in addition.

The engineer drops the environment key, chooses IAM/SigV4 for the worker, and makes sure the `AnthropicSelfHostedEnvironmentAccess` managed policy is in place for it.